**Q: Our team shares Claude Code memory and an onboarding guide across the org. What does the compliance feed show when those shared things change?**

The Compliance API's `GET /v1/compliance/activities` feed has four relevant activity types. An update to the Claude Code team memory shared with the organization is `claude_code_team_memory_updated`. Adding an RBAC (role-based access control) group to the team-memory ACL (access control list), or removing one, is `claude_code_team_memory_acl_updated`. A team onboarding guide being created, updated, or deleted is `claude_code_team_onboarding_guide_updated`, one type for all three actions. Separately, `claude_code_usage_data_deleted` is recorded when all of the organization's Claude Code usage data is deleted from its usage analytics. Any of these names works as an `activity_types[]` filter value.